A data analyst at a furniture retailer does most of her work in Claude Code, and several times a day she asks about her team's Snowflake data. She wants those requests carried out by Cortex Code without having to pass each one along herself.

The Snowflake Cortex Code plugin addresses this. It is listed in the Claude plugin marketplace on claude.com, at https://claude.com/marketplace/plugins/snowflake-cortex-code, and its listing describes its purpose in one line: "Automatically route Snowflake prompts from Claude Code to Cortex Code for execution."

According to that description, the analyst writes her prompt in Claude Code. When the prompt concerns Snowflake, the plugin routes it to Cortex Code, which is where execution takes place. The routing is automatic, so the handoff is the plugin's job. The marketplace page also carries a link for viewing the plugin's source.